The Pigment connector for Claude supports four kinds of work on data from a Pigment workspace, according to its Claude marketplace listing: querying metrics, surfacing insights, generating forecasts and creating reports. The listing also states that all requests respect the user's existing permissions and access controls.